`seedReadState(path, mtime)` is a method on the `Query` object of the TypeScript Agent SDK that marks a file as already read. With the mark in place, a later Edit of the file doesn't fail with `File has not been read yet`. Call it when your application has removed an earlier `Read` result from the conversation context and Claude is about to edit that same file. The method requires TypeScript SDK v0.2.83 or later.

```typescript
// q is the Query object; stat describes the file at the time of the earlier read
await q.seedReadState(path, Math.floor(stat.mtimeMs));
```